A credential labeled **New** on Amplitude's connector page tells a Claude Tag admin that the sign-in setup finished and the connector was saved. The page opens once the sign-in window has closed. Inside that window, the admin logs in as the Amplitude user dedicated to the connector, not with a personal account, and approves access. The window is launched from the bottom of the connect form by clicking **Sign in with Amplitude**.